The environment lifecycle in Claude Managed Agents (beta) separates a lasting configuration from per-session sandboxes. An environment, which defines how the agent's sandbox is set up, remains until a developer archives or deletes it. Sandbox instances are not shared: each session receives its own, even if many sessions point to one environment. As a result, filesystem state in one session is not shared with any other session.